Granting a team additional access in Zoom Revenue Accelerator needs the same OAuth scope as creating a team, and taking that access away needs the same scope as deleting one. In the granular-scopes reference of the Zoom plugin (Anthropic's knowledge-work-plugins repository), grants to the current or target teams fall under `zra:write:team:admin` and removals from the current or target teams under `zra:delete:team:admin`. Renaming a team and moving it to a new parent share a third scope, `zra:update:team:admin`.